**How to take a creator campaign from search to review with Hermoso Creators & Affiliates**

The Hermoso Creators & Affiliates plugin for Claude bundles Hermoso Creator Campaigns, a connection to app.hermoso.ai, with three skills. Each skill handles one stage of a creator campaign, which is a campaign where a brand pays creators for posts about it.

1. **Look for creators with find-creators.** Give it the brand's niche. The skill searches organic TikTok, Instagram Reels and YouTube, then lists the creators who post about that niche. The list is alphabetical and shows each creator's public counts, including posts found.

2. **Set up the campaign with run-creator-campaign.** This skill sets up and runs the campaign. Two of its tasks are writing the brief and picking the payout model, meaning the rule by which creators are paid. The choices are per 1,000 verified views, per approved post, or a pool.

3. **Check submissions with review-campaign-posts.** Once creators have responded, this skill reviews what they submitted to the Hermoso campaign. It covers the creators who are waiting to join and the posts that are waiting for a decision. For those posts it includes the views, likes and comments that each platform reports.